**I thought Claude Code always compressed big images for me, so why is it telling me compression failed?**

Automatic resizing is the normal behavior in Claude Code, but it can fail. When the `Unable to resize image` error reports a dimension or size limit, you have to shrink the file yourself. One such message reads:

```text
Unable to resize image — dimensions exceed the 2000x2000px limit and image processing failed. Please resize the image to reduce its pixel dimensions.
```

Another form says the image exceeds the API limit and compression failed. In either case, resize or recompress the image so it falls below the limit quoted in your message, which may differ from 2000x2000px, and then attach it.